An engineer at a meal-delivery startup keeps asking an admin for screenshots of Claude API spending, believing her account can't show it. She also suspects that lunchtime bursts of orders are hitting rate limits.

The Claude Console answers both questions directly. Since June 23, 2025, users with the Developer role can open the Cost page at `https://console.anthropic.com/settings/cost`. Until then, that role could view the Usage page but not the Cost page, which explains the screenshot habit.

For the lunchtime problem, she opens the Usage page at `https://console.anthropic.com/settings/usage`. On May 22, 2025, it gained minute-level and hour-level granularity, along with 429 error rates. A 429 is the API's `rate_limit_error`, so she can compare those errors with the busiest minutes.